**If a colleague inherits our AI Governance plugin setup, can they see which documents it was built from?**

They can check the Seed documents table at the end of the practice profile. Seed documents are the materials a team shares during the cold-start interview of ai-governance-legal, the AI Governance plugin in Anthropic's claude-for-legal repository. The template logs a location, a date reviewed and notes for five document types: the AI/acceptable use policy, a reference impact assessment, a key vendor AI agreement, the model inventory, and the allowlist/blocklist. Placeholders in the notes column suggest what to enter, such as the policy version or "none — baseline used", the feature or use case the assessment was for, and the vendor name.